Scores of 4 to 5.5 out of 10 were what the best tested models reached when the AI spreadsheet tool Shortcut first launched, and Shortcut lead Nico Christie reported a task failure rate of roughly 70% with model providers other than Anthropic. The scores came from realistic, difficult Excel problems with verifiably correct answers, a benchmarking infrastructure for measuring AI on spreadsheet tasks that was built by Fundamental Research Labs, Shortcut's maker.